**Code review: session creation for a multiagent support workflow**

The change under review creates a Claude Managed Agents (beta) multiagent session with the Python SDK. It passes two vaults, which are collections of stored third-party credentials. Both hold an MCP credential with the same `mcp_server_url`, the URL by which MCP credentials are matched to servers. The stated goal is for the customer's own token to be used.

```python
session = client.beta.sessions.create(
    agent=agent.id,
    environment_id=environment.id,
    vault_ids=[fallback_vault.id, user_vault.id],
    title="Ticket triage for Alice",
)
```

**Comment 1: the order defeats the goal.** Passing a list in `vault_ids` is the correct way to attach vaults. When several of them match a server, though, the first matching vault wins, so `fallback_vault` supplies the token here. Change the line to:

```python
vault_ids=[user_vault.id, fallback_vault.id],
```

**Comment 2: no per-thread wiring is needed.** The pull request description asks how the other agents get credentials. The session's vault credentials apply to every thread. An agent authenticates with them when its own definition declares the matching MCP server, so check the definition of each agent that needs the server.

**Comment 3: handle the case with no match.** One agent declares a second MCP server that neither vault covers. The platform will still try that connection, unauthenticated. If that server requires authentication, the attempt errors, so add a credential for its URL to one of the vaults.

**Comment 4: ports to other languages.** The same parameter is `VaultIDs` in Go, `VaultIds` in C#, `vaultIds` in Java and `vaultIDs` in PHP.